Colleagues at a logistics firm keep typing misspelled values into a shortcut that Hana built for Claude Code, and the work starts before anyone notices. She wonders where the checking ought to happen and what her options are.

The command-development skill of Anthropic's plugin-dev plugin includes a reference, plugin-features-reference.md, that says plugin commands "should validate inputs before processing". It names three validation approaches:

1. Bash validation using grep/test
2. Inline validation in the prompt
3. Script-based validation

The first runs a shell check through the command's `` !` `` bash syntax. One of the reference's examples tests the first argument, `$1`, this way:

```markdown
Check file: !`test -f $1 && echo "EXISTS" || echo "MISSING"`
```

The second puts the conditions in the prompt text itself, and the third hands the check to a script. Whichever Hana picks, the check belongs ahead of the processing steps.